Four needs shape a GitHub Actions workflow that applies Claude API resource files with the `ant` CLI's `ant apply` on every push to `main`. Its own lockfile commit must not start it again, which `paths-ignore: [claude-lock.json]` handles. Runs should be gated by required reviewers and restricted to `main`, which a protected GitHub environment such as `environment: agents-prod` provides. Requesting the identity token calls for the permission `id-token: write`. Pushing the updated lockfile back to the branch calls for `contents: write`.